`egress.gateway_listen` and `egress.gateway_proxy_address` both hold addresses for the egress gateway of self-hosted Claude Managed Agents, but they describe different connections. `egress.gateway_listen` (`CMA_EGRESS__GATEWAY_LISTEN`) belongs to the server: it is a second listener that serves the gateway only, and its default `:8410` binds to every interface. `egress.gateway_proxy_address` (`CMA_EGRESS__GATEWAY_PROXY_ADDRESS`) is the `host:port` that sandboxes use to reach the gateway's proxy port. It is required and has no default. Set either one only with `egress.gateway_enabled: true`.